Oskar maintains the Terraform modules at a game studio. While declaring the studio's encryption key for its Anthropic organization, he finds a setting for where data resides and asks which values it accepts and whether he can revise it later.

That setting is the optional `geo` argument of the `anthropic_external_key` resource in the Anthropic Terraform provider. It sets the data residency geo, and `"us"` is the only supported value.

```terraform
resource "anthropic_external_key" "example_external_key" {
  geo = "us"
  provider_config = {
    aws = {
      kms_arn = "arn:aws:kms:us-east-1:111122223333:key/abcd1234-5678-90ab-cdef-000011112222"
    }
  }
}
```

The ARN is a sample value. Oskar can change `geo` only while no workspace, whether active or archived, has this key as its `external_key_id`. After that point a clean plan is misleading: Terraform still shows an update, but the API refuses it and the apply fails.